The owner of a greeting-card app doubts the developer's claim that a new Claude API prompt writes warmer messages. The warmth scores come from another model, and nobody has checked whether they match human opinion.

Calibration against human labels answers that doubt. Claude Platform's eval guidance says to validate an LLM judge, the model doing the scoring, on a few dozen cases that a human labelled independently, and to report the agreement. If agreement on clear-cut cases is well below about 90%, the judge prompt needs another iteration before its scores can steer changes.

The developer asks a staff writer to label a few dozen messages without seeing the judge's verdicts, runs the judge on the same messages, and compares. That agreement figure is what lets a cautious owner trust a judge-graded taste metric such as warmth at all.